**Q: We want to post a feature risk assessment to a ticket that lots of people can see. My understanding is that the product-legal skill has Claude remove the work-product header from that copy only, and the original stays intact. Is that right?**

Yes. The feature-risk-assessment skill in Anthropic's claude-for-legal repository covers this case, and a broadly-shared ticket is the example it gives. The assessment normally opens with a work-product header taken from the plugin's configuration file. When the document will be shared with anyone outside the privileged loop, the skill tells Claude to drop that header only for the externally-facing copy and to keep the privileged original in the matter file. You end up with two versions: a shared copy without the header and a privileged original that still carries it.